Restricting Claude Code to approved marketplaces doesn't stop a user from loading a plugin for one session with a command such as `claude --plugin-dir ./x`. The allowlist has no effect on `--plugin-dir`, and the current settings schema offers no way to gate the flag through it. Administrators who want the flag rejected add a separate key to managed settings: `"disableSideloadFlags": true`.